The beta endpoint `POST /v1/organizations/users/{user_id}/sign_out`, which signs out a Claude Enterprise member through the Admin API, uses these statuses among others:

| Status | Cause |
| --- | --- |
| 400 `organization_not_enrolled_in_beta` | The endpoint isn't available to the organization. |
| 400 | The `anthropic-beta` value is omitted (the message names it), or the path `id` doesn't start with `user_`. |
| 403 | The key lacks `write:members`. |
| 404 | The organization has no member with that ID. |